The Scope step opens a run of `/claude-api preserved-thinking-migration`, a subcommand of the `claude-api` skill in Claude Code. It checks whether your integration is affected by preserved thinking, then sends three test requests, billed at normal rates, to confirm that the API reports a deliberate edit. The Find step comes next. It captures a few of your own multi-turn sessions, diffs consecutive requests, and lists each place where your code edits the prefix, meaning the `system` prompt, `tools`, and messages that come before a `thinking` block.